# Decision Guide: Which Anthropic Resource Fits an Enterprise Team's Question

Each question below points to a piece or announcement that Anthropic lists on the Claude Resources page.

**Is the agent project behind schedule?** Look beyond the agent itself. Anthropic's "Don't let infrastructure slow down your agent build" holds that difficulty in building the agent is rarely what delays enterprise projects, which are more often blocked on data, access, and infrastructure.

**Is the team building on AWS?** Anthropic's "New ways to build with Claude on AWS" names two options, Claude Managed Agents for Amazon Bedrock and Claude via AWS AI Factories. Anthropic says they give customers more choice in how they build agents and where they deploy Claude.

**Will the agent have real access?** "How Anthropic secures its agents" lists overreach, hijacking and misuse as the three things to plan for. It warns that human approval by itself won't catch all three, which is why Anthropic begins by assuming that any single layer can fail.

**Is the goal to change the software development life cycle (SDLC)?** "The path to an AI-native SDLC: where and how to start" sets out prerequisites and three steps. A team agrees on targets, identifies its biggest bottleneck, and fixes that bottleneck with one team.

**Are the users sellers?** The Salesforce in Claude plugin covers four sales tasks: researching companies, preparing for calls, reviewing pipeline, and drafting updates for the CRM (customer relationship management) system.